A school district's IT coordinator is retiring an old scheduling assistant hosted by Anthropic. A few jobs are still running on it, and he wants to stop new ones from starting without cutting those off. He would also like to review how its setup changed over the year.

An agent in Claude Managed Agents has three lifecycle operations. Update produces a new version of the configuration. List versions returns the full history, which covers his review. Archive makes the agent read-only.

Archiving fits his main goal because it treats old and new work differently. Existing sessions, the instances of the agent already running, keep running. New sessions cannot reference an archived agent. He can list the versions, archive the agent, and let the remaining jobs carry on while nothing further starts from it.